Legal/Compliance Flags is the last of four parts in the review format set by the brand-review skill, which is included in the marketing plugin of Anthropic's knowledge-work-plugins repository. The skill's instruction to Claude for this part is one sentence: "List any legal or compliance concerns separately with recommended actions."